**Status codes of Claude Tag credential errors**

Credential errors arise when a request tries to change a Bundle's credentials in the Claude Tag API, which is in beta for Claude Enterprise organizations only. Status `400` is the rule for this group. Three codes depart from it: `credential_already_exists` and `credential_host_in_use` both use `409`, and `create_outcome_unknown` uses `503`. Codes such as `credential_auth_required`, `credential_read_only` and `credential_host_not_allowed` follow the `400` rule.